**I'm replacing an organization webhook endpoint by creating a new one at the same URL, then deleting the old one. The create step returns 409. Bug?**

That's the intended behavior. In organization webhooks (beta on the Claude API), a request returns a `409` if it would make two enabled endpoints share a URL. Your old endpoint is still enabled at that address, so the new one conflicts with it.

Delete the old endpoint first, or disable it with an update to `POST /v1/organizations/webhooks/{webhook_endpoint_id}`:

```json
{
  "state": "disabled"
}
```

Anthropic skips events for a disabled endpoint and doesn't send them later, so catch up on missed events afterward. Updating the existing endpoint in place may be simpler, since `name`, `description`, and `enabled_events` can all be changed.